**`onFailure: "block"` and caught errors**

`onFailure: "block"` (`on_failure="block"` in Python) acts only when a Claude Agent SDK hook callback fails. A callback that catches its own error and returns `{}` isn't failing, so the option doesn't block the action. Let the error propagate from a guard. The option requires TypeScript Agent SDK v0.3.317 or later, or Python Agent SDK v0.2.177 or later. In this Python example, `run_checks` stands for your own function.

```python
async def check_policy(input_data, tool_use_id, context):
    try:
        return await run_checks(input_data)
    except Exception:
        return {}  # not a failure, so nothing is blocked
```